Session threads and run phases are the units for observing multiagent work in Claude Managed Agents (beta). A thread is a context-isolated event stream with its own conversation history. Every agent on the roster (`subagents.predefined_agents`) works in a session thread of its own, which a developer can list and stream. A workflow run, the background execution of an agent-written multi-agent program, is followed by its phases, and each of the run's threads can be read. Runs exist on the `multiagent_20261001` type, which Amazon Bedrock does not accept.